Plugin versions in the Plugins API are encrypted with the organization's key when Claude Enterprise uses customer-managed encryption keys (CMEK). For each version, the covered items are the display name, description, version number, release notes, files and list of components, such as skills and commands. CMEK reaches Security posture attestations only in part: comments on an attestation are covered, and the remainder of the attestation isn't.